A sync tool for a radio station's scheduling system reads optional values from a spreadsheet and forwards them in Claude API requests. Its Rust code is littered with `if let Some(...)` blocks around setters, and the author isn't sure whether an empty cell should mean "leave this alone" or "erase it."

The Anthropic Rust SDK (the beta `anthropic` crate) makes that choice explicit for nullable fields, those that accept `null`. Bring the extension into scope:

```rust
use anthropic::OptionExt;
```

Then call one of two methods on the `Option` as it is passed to the setter. With `cell.or_unset()`, a `None` keeps the field out of the request altogether. With `cell.or_null()`, a `None` is sent as `null`.

The difference matters, because sending `null` often clears a stored value. An empty cell meaning "no change" calls for `.or_unset()`, and `.or_null()` is for a deliberate erase.